**Q: Can an MCP Community Moderator be removed, and by whom? Also, is there a lock-in if I volunteer?**

Core Maintainers can remove one. Under SEP-2148 (MCP Contributor Ladder, created 2026-01-15), which defines roles in the Model Context Protocol project, Core Maintainers may remove a Community Moderator on two grounds: failure to uphold moderation standards, or Code of Conduct violations. The people who enforce the Code of Conduct on Discord and GitHub Discussions are therefore held to it themselves.

There is no lock-in. A moderator may step down voluntarily at any time. The general process for leaving an MCP role is to notify the relevant leadership, help transition ongoing work, and move to emeritus status.